Volunteers at a food bank report that the inventory agent gives two different answers about which shelf holds canned beans. Its notes show why: an old location, a newer location, and the same pickup schedule written four times.

This is the usual drift in Claude Managed Agents. An agent writes to its memory store as it works, and each write is local and incremental. Across many sessions, the store collects duplicates, contradictions and stale entries.

A dream is the repair for this. Dreams is a research-preview feature on the Claude API in which Claude reads the existing memory store together with past session transcripts and produces a new store. Duplicates are merged, so the four schedule entries are candidates to become one. Stale or contradicted entries are replaced with the latest value, which is what the conflicting shelf locations need.